`agent.message`, `session.error` and the pair `session.status_idle|session.status_terminated` label the three branches of the `case` statement in the interactive loop that Anthropic's `ant` CLI uses for Claude Managed Agents sessions (beta). The status branch breaks out. The error branch prints `.err`, or `unknown` when it is absent, and reading continues because the session may retry. The message branch prints `.text`. Each `$event` is one JSON line that `--transform` has reduced to `type`, `text` and `err`.

```sh
case $(jq -r .type <<<"$event") in
  session.status_idle|session.status_terminated) break ;;
  session.error) printf '\n[Error: %s]\n' "$(jq -r '.err // "unknown"' <<<"$event")" ;;
  agent.message) jq -r '.text // empty' <<<"$event" ;;
esac
```